Session content is included by default in the Claude Cowork events that a Claude Enterprise organization exports to its own monitoring tools, though it can be left out. Responsibility for whatever is exported rests with the organization, because the export lies outside Anthropic's Business Associate Agreement (BAA). This monitoring option, still usable under the HIPAA configuration for Claude Code (local mode) and Cowork (local mode), is OpenTelemetry export.